Lena manages developer laptops running WSL2. Her team installs approved utilities under `/opt/admin` and keeps that folder off `PATH`. One of them is `socat`, which the network proxy of the Claude Code sandbox uses. She had considered editing `PATH` on every laptop.

A managed setting, `sandbox.socatPath`, saves her that work by pointing the proxy at a `socat` binary outside `PATH`. She deploys it in `managed-settings.json`:

```json
{
  "sandbox": {
    "enabled": true,
    "socatPath": "/opt/admin/socat"
  }
}
```

The key's scope is managed settings only, so developers can't set it in their user or project files. It applies on Linux and WSL2 only. Lena has to give an absolute path, because Claude Code drops a relative one and falls back to finding `socat` on `PATH`, which is also the behavior when the key is unset.